A security lead at an insurance company has been handed a quarterly objective that says only to get better at spotting intruders, and he cannot tell how to act on it. Anthropic's post "Preparing your security program for AI-accelerated offense" recommends mapping detection coverage against MITRE ATT&CK, a standard vocabulary of attacker techniques that most detection tools already use. Its argument is that knowing which techniques an organization can detect, and which it can't, is more useful than a general goal to "improve detection." The post also says where to begin: coverage for lateral movement and credential access should be prioritized. The lead can replace the vague objective with a list of ATT&CK techniques marked detectable or not, and work first on the gaps in those two areas.